**Q: I assumed effort sits next to `.model()` and `.maxTokens()` when building a Claude request in Java, but `cannot find symbol` says otherwise. Where does it live?**

**A:** It lives one level down. `MessageCreateParams.Builder` in the Claude API Java SDK has no `.effort()` method. The effort parameter is nested in `OutputConfig`, so you build that object and attach it with `.outputConfig(...)`:

```java
import com.anthropic.models.messages.MessageCreateParams;
import com.anthropic.models.messages.OutputConfig;

MessageCreateParams params = MessageCreateParams.builder()
    .model("claude-opus-5-6")
    .maxTokens(16000L)
    .outputConfig(OutputConfig.builder()
        .effort(OutputConfig.Effort.HIGH)
        .build())
    .addUserMessage("What is the capital of France?")
    .build();
```

The value comes from `OutputConfig.Effort`, which offers `LOW`, `MEDIUM`, `HIGH`, `XHIGH` and `MAX`. On Claude Opus 5.6, used in this example, effort controls thinking depth and defaults to `medium`.